An event planning assistant already has working code that runs tools and returns their output. Its developer has just let Claude find tools on demand and wonders whether a tool found mid-response needs a separate handler.

The existing code is enough. After the Claude API's tool search tool (Claude 4.5 and later models) discovers a tool, Claude calls it with a regular `tool_use` block, and the response ends with `stop_reason: "tool_use"`:

```json
{
  "type": "tool_use",
  "id": "toolu_01XYZ789",
  "name": "get_weather",
  "input": { "location": "San Francisco", "unit": "fahrenheit" }
}
```

The application runs `get_weather` with that input and returns a `tool_result` in a user message, with `tool_use_id` set to `toolu_01XYZ789`, exactly as in standard tool use. The same response also holds a `server_tool_use` block for the search, with a `srvtoolu_...` ID, and that one gets no `tool_result`.